A hotel website, a magazine-style page, and a designer's portfolio fall under hospitality, editorial, and portfolio briefs, where cream backgrounds and serif headlines read well. An analytics dashboard or a developer tool is a different matter, as are fintech, healthcare, and enterprise apps, because the same look fits them poorly. That cream-and-serif look with a terracotta or amber accent is what Claude Opus 4.8 produces by default in web UIs and slide decks.